**Q: Whose security and retention rules apply when someone uses Claude from inside Slack?**

A: Two sets of settings are involved, according to Anthropic's October 1, 2025 announcement. Claude in Slack, the app that adds Claude to a Slack workspace, maintains the same security standards and privacy settings as the user's own Claude account. Slack conversations, meanwhile, follow your organization's retention policies and security settings. Anthropic also says that workspace administrators control organization-wide approval of the app, that individual users authenticate with their existing Claude accounts, and that Claude in Slack accesses only the channels and conversations the user has permission to view.